The Python, TypeScript, Go, Java, Ruby, PHP and C# SDKs for the Claude API gained support for `code_execution_20260120` on June 18, 2026. This is a version of the code execution tool, selected through the tool's `type` with no beta header. Its model availability at that date covered Claude Fable 5, Claude Mythos 5, Claude Opus 4.5 and newer, and Claude Sonnet 4.5 and newer.